A test case id alone is enough to ask for a test run on Kobiton, the mobile testing platform, through the Claude marketplace's Testing plugin. Where the request is incomplete, the responsible skill instructs Claude to complete the missing details using sensible defaults. The run can be built from a test case or from a suite, and an offer to monitor it follows its creation. The skill that does this is named create-test-run.